After an update to Claude Code, Jonas can no longer add his team's plugin catalog, although its git server is on the company's permitted list. He writes the address in a short form with no `https://` prefix and no `git@` part.

His company uses a `hostPattern` entry, a regex on the marketplace host, in the managed `strictKnownMarketplaces` allowlist. A `git` source that has no scheme and isn't in `user@host:path` form has no host, so no such entry matches it. Before v2.1.234, a `strictKnownMarketplaces` `hostPattern` also matched some forms that git doesn't treat as SSH addresses, which can explain why it worked earlier.

Jonas should use a URL with a scheme, such as `https://` or `ssh://`, or an SSH address like `git@git.example.com:tools/plugins.git`. The blocklist behaves differently: a `blockedMarketplaces` `hostPattern` takes a host from a wider set of forms and can still match such an address.